Suppose a team wants Claude's GitHub pull request agent, PR Steward, to handle failing checks, merge conflicts and Important findings from Code Review, to stay out of human reviewers' comments, to regenerate the lockfile instead of editing it, and to retry a flaky check once. Each wish becomes a plain bullet placed after a short frontmatter block:

```markdown
---
name: steward
description: House rules for PR Steward in this repository
user-invocable: false
disable-model-invocation: true
---

- Work on failing checks, merge conflicts, and Important findings from Code Review.
- Leave comments from human reviewers to the author.
- Regenerate `package-lock.json` with `npm install`. Don't edit it directly.
- The `e2e-nightly` check is flaky. Re-run it once before you look for a cause.
```

That text is saved as `.claude/skills/steward/SKILL.md` and merged to the default branch.